`group_by[]=user_id` is a parameter supported by the skills, plugins and connectors endpoints of the Claude Enterprise Analytics API:

```
group_by[]=user_id
```

It turns the org-wide totals seen in the dashboard into one row per user per skill, plugin or connector. The rows show who is running a given skill, how often, and which team members have actually invoked a plugin that was rolled out. The same endpoints can group by RBAC (role-based access control) group or product surface, or filter to a single skill, plugin or connector by name.